**I just added Unify to Claude and I'm staring at an empty chat. What's a good first thing to type?**

The Unify plugin's listing in the Claude marketplace suggests two prompts to try. The first combines prospecting, enrichment and drafting in one request:

> "Find champions from my customer accounts who recently started new roles, get their verified emails and mobile numbers, and draft a sequence"

The second is about reporting on your sales team's activity:

> "Show me the breakdown of tasks completed by reps over the last 30 days."

Use the first if you want new people to contact along with a draft of the outreach, and the second if you want to see what your reps have finished.